**Q: While working out which scopes to ask for in an MCP step-up, can I use anything besides the challenge and my earlier request?**

Yes, there is one optional aid. The Model Context Protocol (MCP) authorization specification, version 2026-07-28, includes a Scope Selection Strategy, and clients MAY consult it for guidance on initial scope selection while they determine scopes during step-up authorization. Step-up authorization is the flow in which a client on an HTTP-based transport requests a new access token with an increased set of scopes after a scope-related error.

Because the keyword is MAY, consulting the strategy is your decision. The basic calculation in this step remains the union of the scopes your client previously requested and the scopes named in the current challenge.